**Q: At what point do I let client traffic back in? `docker compose up --build -d` finished on the old release of self-hosted Claude Managed Agents and the server reports ready.**

Run one functional check first. Restart any port-forward and any workers that you stopped for the rollback. Next, start a new session and ask the agent to run a command. If the command runs, start your clients again. If it doesn't, or if an earlier rollback step failed, keep the clients stopped and troubleshoot the deployment.

The same check applies on Kubernetes after both Helm charts are deployed. Passing it doesn't mean idle cleanup can return: leave that off while you run 0.17.x or earlier, and until your usual idle limit has passed since any backup restore.